A client's memory is not the place to confirm a deadline date; the actual notice or court document is. Facts that an intake depends on need checking with the client or against documents, and a legal conclusion in an AI-assisted summary is only "a starting hypothesis — research before relying on it". A law clinic student works through these checks ahead of analysis. They make up the verification prompts near the end of the summary that `/legal-clinic:client-intake` generates in Anthropic's claude-for-legal legal-clinic plugin.